**Missing and ambiguous fields compared: customer-inquiry-intake in Claude for Manufacturing**

Anthropic's Claude for Manufacturing plugin includes a skill called customer-inquiry-intake, which structures a customer's inquiry for the estimator, the person who works on the quote. The skill keeps two separate lists, called registers: one for missing fields and one for ambiguous fields. Its reference file, `registers.md`, says these two states get collapsed into "incomplete" everywhere else, and that holding them apart is most of the value of a structured intake.

| | Missing | Ambiguous |
|---|---|---|
| What happened | Nobody stated the field | Two sources disagree |
| What it needs | A question to the customer | A decision, usually by the estimator |
| Who resolves it | The customer | The in-house team, sometimes after asking |
| How long it takes | A reply | Often minutes |
| What an entry records | Line, field, why it matters, where it should have come from | Line, field, every value found with its source, why the difference matters |

Both kinds of entry start with the line and the field, and then they diverge. A missing entry has no value to show, so it explains the consequence of the gap and names the place where the information was expected. The reference treats those two items as the actionable part: "Packaging not stated" is only a complaint, while the same entry with a reason and an expected origin becomes a question that, in the reference's words, "answers itself half the time." An ambiguous entry has more than one value, so it lists all of them and says where each was found.

The skill warns against merging the registers into one list. An estimator handed a merged list has to re-sort it before doing anything else, and that sorting is the work the intake was meant to remove.